**Q: I assumed adding and removing Jira Cloud watchers both take a JSON object like `{"accountId":"..."}`, the way assigning does. Is that how it works?**

No, neither call uses that object. The watchers endpoint, `/rest/api/3/issue/{keyOrId}/watchers`, supports GET, POST and DELETE. According to the `jira-api` skill's endpoint reference in Anthropic's anthropics/claude-tag-plugins repository, POST and DELETE receive the user's `accountId` in different ways.

For POST, the body is a bare JSON string containing the `accountId`, with no braces and no key:

```json
"accountId"
```

DELETE has no body at all. The user is passed as a query parameter:

```
DELETE /rest/api/3/issue/{keyOrId}/watchers?accountId=...
```